At year's end, a bookkeeper faces a messy directory on her client's Files.com site. She needs to locate last quarter's statements, set up a folder for the new year, duplicate a template into it and remove an outdated draft. She asks whether Claude has tools for each step.

The Files.com MCP connector, listed in the Claude marketplace, brings a Files.com site into Claude, and its tool list includes four for files and folders:

- Find_File, for locating the statements
- Create_Folder, for the new year's folder
- Copy_File, for duplicating the template
- Delete_File, for the outdated draft

All four run under the existing Files.com permissions and access controls of the account she connects, so Claude can act only on files and folders that account is authorized to use.